Keep-tail compaction, which summarizes older conversation turns and resends recent ones verbatim, is offered in beta on six platforms: the Claude API, Amazon Bedrock, Amazon Bedrock (bedrock-runtime), Claude Platform on AWS, Claude Models on Google Cloud (Google managed) and Microsoft Foundry. The `bedrock-runtime` option has its own condition. There the feature is reached through the InvokeModel API, and the beta `compact-2026-09-04` goes in the request body.